# Reference table: exclusions from HIPAA readiness on the Claude API, grouped by type

HIPAA readiness lets an organization with a signed Business Associate Agreement (BAA) send protected health information (PHI) through eligible Claude API features. Its exclusions fall into four groups.

| Group | What is excluded | Detail |
|---|---|---|
| Anthropic products | Claude Free, Pro, Max, and Ultra plans | Consumer products are not covered. |
| Anthropic products | Claude Code | Not covered under HIPAA readiness. |
| Anthropic products | Claude Console interface | Enabling HIPAA readiness from Console settings is supported; processing PHI through the Console is not covered. |
| Other operators | Amazon Bedrock; Claude Models on Google Cloud (Google managed) | These platforms are partner-operated, so consult their own compliance documentation. |
| Other operators | Third-party integrations | Data processed by external tools or services connected to your application is not covered. |
| Features and arrangements | Beta features | Generally outside the BAA, unless the feature eligibility table explicitly lists the feature as eligible. |
| Features and arrangements | Enterprise Frontier Safeguards (EFS) | Not HIPAA-eligible and not under the BAA. Never send PHI to a workspace that uses EFS. |
| Retention cases | Flagged content and legal holds | Not covered by HIPAA readiness. |

Two rows need extra care. The Google Cloud exclusion applies to the Google managed offering. On Claude Models on Google Cloud (Anthropic managed), HIPAA readiness does apply to the eligible features that the platform supports.

The EFS row reaches beyond one workspace. When a company confirms that an organization doesn't process PHI in order to get EFS for it, Anthropic records that confirmation. The organization can then no longer turn on HIPAA readiness, and the Console hides its **HIPAA compliance** card. PHI workloads need a separate organization.